Kenji maintains a rehearsal app for a community choir that meets on Zoom. He wants each singer's panel to update when that singer's role or name changes, and to show a reminder when their microphone is muted or their camera is off.

The Zoom Apps SDK has two events about the current user, both documented in the partner-built Zoom plugin's zoom-apps-sdk skill. `onMyUserContextChange` fires when the user's context changes (role, name, mute status and so on) and provides `role` and `screenName`. `onMyMediaChange` fires when the user's audio or video status changes and provides `audio` and `video`.

```javascript
zoomSdk.addEventListener('onMyUserContextChange', (event) => {
  const { role, screenName } = event;
});

zoomSdk.addEventListener('onMyMediaChange', (event) => {
  const { audio, video } = event;
  // audio: { muted: true/false }
  // video: { started: true/false }
});
```

Both names go in `capabilities`, and both listeners are added after a successful `zoomSdk.config()`.